**Q: Which permission lets my role change the Compliance API setting? I'm building a least-privilege policy for Enterprise Frontier Safeguards on Claude Platform on AWS.**

That's `UpdateComplianceSettings`. It belongs to a group of four `aws-external-anthropic` actions that a policy of your own must allow on `Resource: "*"`, on top of the storage destination actions. The other three are `GetAccountPrograms`, which shows what Anthropic has approved for your organization; `GetAccountWorkspacePolicy`, which shows your organization's policy for new workspaces; and `UpdateAccountWorkspacePolicy`, which changes that policy.

The Compliance API setting matters here: turning on Enterprise Frontier Safeguards (beta) also turns on Access Transparency unless it's already on, and with the Compliance API off, Access Transparency can't turn on and Anthropic refuses the save.